**Do users have to go back through the Claude login screen every time my backend needs an up-to-date ID token?**

No, provided the user has a sign-in connection with your app. A sign-in connection records a lasting link between your app and that person's Claude account, and it lets the app obtain new ID tokens with no further sign-in. It lasts until it ends, for example when you or the user unlinks the app.

Plan for change, though. Signing in with Claude is a Beta Service, which means prerelease software covered by your agreement with Anthropic (the Commercial Terms of Service, for example) and by the Service Specific Terms. During the beta, endpoints, parameters and behavior can change, and the feature might not be suitable for production use.